Letting Claude both search the web and retrieve page content in a Claude API request takes two short entries in the `tools` array. The entry named `web_search` uses the type `web_search_20260318`, and the entry named `web_fetch` uses the type `web_fetch_20260318`. Once they are present, Claude handles queries and fetching on the server side.

```json
{"tools": [{"type": "web_search_20260318", "name": "web_search"}, {"type": "web_fetch_20260318", "name": "web_fetch"}]}
```